Mei leads a two-person research desk. Each time she begins looking at a new company in Claude, she pastes in her firm's writing rules and last quarter's write-up again, and her conversations end up scattered.

Before starting a financial analysis workflow in Claude, she should set up a workspace. There are two steps: create a project for the analysis, and upload reference documents such as previous analyses or style guides. This maintains context and organization as the work moves from retrieving data, to analyzing it, to creating deliverables.

Mei's house style guide and her earlier write-up are exactly the kind of files to upload to the project. The example workflows in Claude Academy's financial analysis tutorial also assume that the necessary data integrations are already enabled, so she should confirm that before her first retrieval prompt.